The `docker-compose.yaml` written by `/create-docker-mcp-tunnel`, the command in Anthropic's mcp-tunnels plugin, pins its mcp-proxy and cloudflared images by digest. The proxy image is `us-docker.pkg.dev/anthropic-public-registry/images/mcp-proxy`, started with `-config /etc/mcp-proxy/config.yaml`, and both its config file and `./data` are mounted read-only. The tunnel agent comes from `cloudflare/cloudflared`, also referenced by a sha256 digest.

```yaml
services:
  mcp-proxy:
    image: us-docker.pkg.dev/anthropic-public-registry/images/mcp-proxy@sha256:6b9adedbf2763143ec72f106ecaf0ce7fd3294e89b208f54a1db97a33d14c5ba
    command: ["-config", "/etc/mcp-proxy/config.yaml"]
    volumes:
      - ./config/mcp-proxy.yaml:/etc/mcp-proxy/config.yaml:ro
      - ./data:/data:ro
    restart: unless-stopped
```